Gareth is writing an internal guide to how his company's support staff work with Claude in Slack through Claude Tag. He wants real sessions as examples and has been asking colleagues to paste their threads into a shared document, which gives him only fragments.

His company is on an Enterprise plan, so the Compliance API fits. The Claude Code 2.1.323 release (November 12, 2026) added Claude Tag sessions started in Slack to the Compliance API on Enterprise plans, in beta. It offered two operations: listing the sessions and reading their transcripts.

Gareth lists the sessions, picks the ones that he needs and reads those transcripts. He keeps the conditions in mind: the addition was a beta, it was for Enterprise plans, and it covered Claude Tag sessions started in Slack.